**I do credit work, so I mostly care about debt and turnover. Am I right that the Claude cookbook's financial ratio skill handles interest coverage and inventory turnover?**

Yes, both are on its list. The analyzing-financial-statements skill in Anthropic's claude-cookbooks repository puts interest coverage among its leverage ratios, together with debt-to-equity and debt service coverage. Inventory turnover belongs to its efficiency ratios, where the other two are asset turnover and receivables turnover. That gives three leverage ratios and three efficiency ratios, and the skill is written to calculate each of them and to interpret the result.